The origin and the saved checkpoint are the two things a customer holds when verifying an Access Transparency transparency log, a beta feature read through the Compliance API. The origin is the log's fixed identifying string, `axt.anthropic.com/<organization UUID>`, which you derive yourself from your organization UUID. The saved checkpoint is the signed statement of the log's contents that you kept from your previous run. The checks execute on your own infrastructure, and every API response counts as untrusted until it verifies against both.